**Q: I've been maintaining Claude Code plugins for a while. My read is that Anthropic's migration advice doesn't mean replacing every command hook with a prompt hook. Correct?**

Correct. The plugin-dev hook migration guide says command hooks, which run a shell command or script, "still have their place", and it lists three cases for keeping them instead of moving to LLM-evaluated prompt hooks.

1. **Deterministic checks**: validation is purely mathematical or deterministic. The guide's example checks a file's size.
2. **External tool integration**: the hook calls an outside tool that provides a yes/no answer, such as a security scanner.
3. **Very fast checks (under 50ms)**: performance is critical and the logic is simple. The example here is a quick regex on the Bash command.